Pulling a product name out of thousands of short messages is simple, high-volume work, and the cheapest, fastest effort level, `low`, suits it, as it does chat and short tool tasks. A long agent prompt is different, because `low` raises the chance of an early stop or a missed search or check. Longer agent tasks, knowledge work and strict instruction following go to `high`, while `medium` covers most other work, including agentic coding. This guidance is for Claude Haiku 5.5, which supports all five levels and targets latency-sensitive classification, extraction and routing.